**Q: We keep our own copy of each meeting's state, built from Zoom webhooks. If an event never shows up, how do we repair that copy?**

Poll the REST API. The Zoom plugin's distributed meeting fallback reference (anthropics/knowledge-work-plugins) provides `reconcileMeetingState(meetingId, hostUserId, deps)` as the fallback for missed webhook events. It fetches `https://api.zoom.us/v2/meetings/{meetingId}` with a bearer token from the token broker, the central component that supplies access tokens. If the response is not OK, it returns and changes nothing. Otherwise it merges the API data over the projected state, meaning your webhook-built copy:

```ts
const apiState = await res.json();
const projected = (await deps.stateStore.get(meetingId)) || {};
const merged = {
  ...projected,
  status: apiState.status || projected.status,
  topic: apiState.topic || projected.topic,
  hostId: hostUserId,
  reconciledAt: Date.now(),
};
await deps.stateStore.put(meetingId, merged);
```

The API's `status` and `topic` win, and projected values stay when the API has none. `hostId` and `reconciledAt` are set before the write to the state store.